A campsite reservation assistant stamps its system prompt with the current time and offers Claude a different list of tools depending on which page the camper is viewing. Prompt caching is switched on, yet `response.usage.cache_read_input_tokens`, the count of tokens served from the cache, stays at zero.

```typescript
// Changes on every request
const system = `Time: ${Date.now()}\n${campsiteRules}`;
```

Claude API prompt caching is a prefix match, and any byte change in the prefix invalidates everything after it. Both habits are silent invalidators, meaning changes that defeat the cache unnoticed. The known ones include:

- `Date.now()` in the system prompt
- a UUID in the system prompt
- non-deterministic key ordering
- a tool set that varies between requests

The TypeScript fix is to send `campsiteRules` unchanged as the system prompt, keep one tool set in a deterministic order, make key ordering stable, and then check `cache_read_input_tokens` again on repeated requests.